**Q: Both our old and new Claude Enterprise MCP tunnels live on one Docker host. How do I shut off only the old one?**

The directory decides which install you affect, so change into the old install's directory and run:

```bash
docker compose down
```

Running a removal command in the `mcp-tunnel-3` directory would act on the new install instead. After the containers are down, there's a second task: remove the old install's renewal job from the host's schedule.

This is the stop step for replacing a tunnel whose page says "This is a beta tunnel". It comes after members have connected to the new connectors and the old connectors have been removed. If the old tunnel has several installs, go through both tasks for each one.